Claude Code was Spotify's choice for its background coding agent because it proved easy to prompt, effective at navigating codebases and straightforward to integrate with existing infrastructure. Anthropic's case study adds that the architecture suited Spotify's focus on automated background coding over interactive development, which removed the need for custom user interfaces. Claude Code's hooks system let Spotify run deterministic actions before and after the agent, fitting it into existing workflows. Spotify's engineering team collaborated with Anthropic's Applied AI team on best practices throughout.